A customer's email leaves out the overall dimensions of a weldment. The inside sales coordinator suspects it may be too big for the plant and asks whether the request will be rejected automatically.

It will not. In Anthropic's Claude for Manufacturing plugin, the `customer-inquiry-intake` skill has hard disqualifiers, violations such as a size outside the envelope that halt the automated sequence with a no-bid recommendation. Only violations determinable from stated facts qualify. When the disqualifier depends on a missing field, it becomes a scoring input for the bid/no-bid recommendation instead. The skill's reasoning is that "Stopping on a blank is guessing", and a stop would keep the plant from asking the very question that resolves it.

Softer issues are handled similarly. A tight but achievable tolerance, an awkward material or a date that looks difficult carries forward as scoring input and stops nothing.